A web engineer at a bookkeeping firm finds that clients on Firefox enter the video session without error, but then picture and sound cut out or never show up. The Zoom plugin's troubleshooting guide for the Zoom Video SDK on the web records this pitfall from production-style waiting-room flows: the session joins while the media pipeline is flaky or blank.

The guide blames the Content Security Policy (CSP), which is blocking the WebAssembly execution that `js_media.min.js` uses. The fix is to make sure the CSP `script-src` directive includes:

```text
'wasm-unsafe-eval' 'unsafe-eval'
```

Two further parts of the policy matter. The required Zoom domains must stay in `script-src`, and `worker-src blob:` must be allowed.